`zoom_events:read:session_token` is the granular OAuth scope for the Zoom Events endpoint named "Get ticket session join token by Event ID and Session ID". Its admin form is `zoom_events:read:session_token:admin`. The endpoint appears in the Sessions group of the scopes reference that the partner-built Zoom plugin includes in Anthropic's knowledge-work-plugins GitHub repository, where it is listed with exactly these two scopes.

```
zoom_events:read:session_token
zoom_events:read:session_token:admin
```